**Q: Is there a template for writing a Sora 2 image-to-video prompt in QuickDesign?**

The QuickDesign skill in the anthropics/claude-plugins-community repository gives a compact four-line skeleton for Sora 2 Image-to-Video (`sora2-i2v`):

```
<scene description with subject + setting + lighting + mood>.
The person says: "<verbatim quoted speech>".
No music score. No subtitles or on-screen text.
<aspect ratio> format.
```

The opening line describes the scene, covering subject, setting, lighting and mood. The second carries the spoken words, quoted verbatim. The third is fixed text that tells Sora 2 to leave out a music score, subtitles and on-screen text. The last states the aspect ratio followed by the word `format.` Each part in angle brackets is a placeholder to replace with your own content.